A standalone workspace with a monthly spend limit, used for the scanning job alone rather than the Default Workspace, is the recommended starting point. With a workspace chosen, an organization admin opens Settings → Workload identity → Connect workload in the Claude Console. There the admin picks New provider → GitHub Actions as issuer (Registered issuer when the tile already says Registered) and creates a service account through New account as the target. These steps begin workload identity federation for the Claude Security Plugin's GitHub Action.